A team lead at a small design studio is writing an internal guide to using Evernote with Claude. She wants to tell colleagues precisely what can be looked up, since some will be hunting for notes while others need a tag, a notebook or a to-do.

The Evernote plugin, listed in the Claude marketplace, includes six search tools:

- `search_notes`
- `search_notebooks`
- `search_spaces`
- `search_tags`
- `search_tasks`
- `semantic_search`

Five of the names point to a kind of item in an Evernote account: notes, notebooks, Spaces, tags and tasks. The sixth matches the plugin's search by meaning, which the listing describes as surfacing notes by what they're about even when the user can't remember the words used. The listing also describes keyword search with Evernote's search grammar, filtering by notebook, tag and date, and finding owned or assigned tasks filtered by priority.